Ravi administers his team's MongoDB Atlas account, and a developer has asked him to prepare a place for the articles that a Claude chatbot will search. The cluster exists, but Ravi needs to know what to create inside it and what to call it. The developer is following the March 2024 Claude Cookbook tutorial on building a RAG system with Claude and MongoDB, which fixes both names.

Ravi opens the cluster page and clicks "+ Create Database". He names the database `tech_news` and the collection, which will hold the article records, `hacker_noon_tech_news`. The tutorial's Python code refers to these same names when it connects:

```python
DB_NAME = "tech_news"
COLLECTION_NAME = "hacker_noon_tech_news"
```

The vector search that answers chatbot queries later runs against the records in `hacker_noon_tech_news`.